Two engineers at a podcast-advertising marketplace compare requests character by character. One pastes a subagent's stream URL into a saved API-client collection and it connects. The other's newly written backend calls the identical URL and receives a 404, as though the thread had never been created.

The URL is fine, and the difference is in the headers. Claude Managed Agents thread endpoints are beta-gated: for a request that lacks the managed-agents beta header, they don't exist. The new backend builds its HTTP requests by hand and omits that header, while the saved collection includes it. Adding it to calls such as `GET /v1/sessions/{sid}/threads/{tid}/stream` resolves this case.

A missing header is one cause of a 404 on a stream URL. The others are a wrong ID and a wrong path, for example `/threads/{tid}/events/stream`, which doesn't exist.